**Q: I'm planning to pull everything that changed in Salesforce over the last 90 days with one call to the `updated` endpoint. That should work, shouldn't it?**

It won't. The Salesforce REST endpoints `GET /sobjects/{type}/updated` and `GET /sobjects/{type}/deleted` take `start` and `end` params with three conditions, as listed in the salesforce-api skill of Anthropic's claude-tag-plugins repository: the values must be ISO-8601, at most 30 days apart and at most 30 days old. A 90-day window breaks the spacing limit, and splitting it into three calls doesn't help, because the older windows break the age limit.

Both endpoints return record IDs. `updated` gives the IDs updated in the window, and `deleted` gives the IDs deleted in it, each for the object named in `{type}`.